An adaptive thinking request to Claude Haiku 5.5 pairs two Messages API fields: `thinking`, set to the `adaptive` type, and `output_config.effort`, which sets how much the model thinks. In full:

```json
{
  "model": "claude-haiku-5-5",
  "max_tokens": 16000,
  "thinking": { "type": "adaptive" },
  "output_config": { "effort": "medium" },
  "messages": [{ "role": "user", "content": "..." }]
}
```

This body stands in for a Claude Haiku 4.5 request whose setting was `"thinking": {"type": "enabled", "budget_tokens": 8000}`. That older budget form returns a 400 error on Claude Haiku 5.5, so it has to be rewritten during migration.